**Outside review and focused stages in Claude Code**

Familiarity with an implementation can hide its problems. A Claude Code subagent, starting with its own context, has seen none of the tradeoffs, discarded approaches, or assumptions behind the code, so it can catch what the main session overlooks. Anthropic's subagents guide names this "independent review." For multi-stage tasks, one subagent designs, another implements from a clean spec, and a third tests, with explicit handoffs keeping each phase focused. The guide's term for that chain is "pipeline workflow."